# Troubleshooting Claude Tag: a bundle change doesn't seem to take effect

These entries cover Claude's behavior in Slack after an admin changes where a bundle (a set of access granted to Claude) applies.

**Claude in an existing thread still uses the old setup.** A running thread holds on to the skills, plugins and custom instructions it had when it started. Bundle changes take full effect only in threads started afterward, so check the result in a new top-level thread.

**A newly added connector goes unused in an older thread.** The connector is usable there. Ask Claude to use the service by name.

**You aren't sure when top-level replies will change.** Outside any thread, at the channel's top level, Claude works from one long-lived channel session. After a configuration change, the next message in the channel causes Claude to replace that session, and top-level replies reflect the change from then on.

**Claude still has access after you removed a bundle from the channel.** Channels inherit bundles from their workspace and from the **Slack** scope, which covers every connected workspace and channel. Taking a bundle off a channel removes only what the channel itself added. Look at the workspace's page and the **Slack** page on the **Channels** tab at `claude.ai/admin-settings/claude-tag`, since bundles there continue to apply in the channel.

**You want to remove a bundle on a channel's own page.** That route works when the bundle was added to the channel directly, whether from the bundle's page or from the channel's page. Under **Claude's access**, open the bundle's row menu and select **Remove from** followed by the place's name, and the bundle comes off at once. A workspace's page works the same way for bundles added to that workspace directly.